# Worked example: handing a Claude Code plugin to two colleagues

Mara has built a Claude Code plugin called `deploy-helper`, and only Ben and Ines want it. She skips the marketplace, the JSON catalog used for publishing, and shares the plugin directly. The plugin's folder is all this route requires, and only the people she gives it to can install it.

**Getting the files.** The plugin isn't in a repository, so Mara sends Ben a `.zip` and Ines the directory. Had it been in a git repository, they could have cloned it and loaded the checkout, or started Claude Code from the shell with `--plugin-url` aimed at a `.zip` that Mara attached to a release.

**Ben tries it once.** He unzips the file and runs:

```bash
claude --plugin-dir ./deploy-helper
```

The plugin loads for that single session. Unzipping was optional, because the path may be a clone, an unzipped folder, or the `.zip` itself.

**Ines wants it every day.** She moves the whole plugin directory, including its `.claude-plugin/plugin.json`, under `~/.claude/skills/`. Claude Code now loads it at each startup. One exception applies: if her administrator has blocked skills-directory plugins, it won't load this way.

**A week later, Mara fixes a bug.** Neither colleague receives the fix automatically, since each is loading the copy she sent. Mara has to send the new files. With the git route they would have needed to pull the repository or download the `.zip` again.